**Q: Claude is deployed in Microsoft Foundry, but where's my endpoint and key? The walkthrough I'm following doesn't match my screen at all.**

The portal has two layouts, so check the **New Foundry** toggle first.

With the toggle on, select **Build** in the upper-right navigation, then **Models** in the left pane, and open your Claude deployment. Its **Details** tab lists the **Target URI**, which is your endpoint URL, and the **Key**, which is your API key.

With the toggle off, you are in the classic layout and the menus differ. Open **Models + endpoints**, found under **My assets**, to see your deployments and their endpoint details. In that layout you find and deploy models from **Model catalog** in the left pane.